**Q: I named my Python Agent SDK server `calculator`, so the entry in `allowed_tools` should be `mcp__calculator__add`, yes?**

Not if you register it under a different key. In this Claude Agent SDK for Python pattern, the allowed tool names use the key from the `mcp_servers` dict, not the server's `name`:

```python
from claude_agent_sdk import tool, create_sdk_mcp_server, ClaudeAgentOptions


@tool("add", "Add two numbers", {"a": float, "b": float})
async def add(args):
    return {"content": [{"type": "text", "text": f"Sum: {args['a'] + args['b']}"}]}


@tool("multiply", "Multiply two numbers", {"a": float, "b": float})
async def multiply(args):
    return {"content": [{"type": "text", "text": f"Product: {args['a'] * args['b']}"}]}


calculator = create_sdk_mcp_server(
    name="calculator",
    version="2.0.0",
    tools=[add, multiply],
)

options = ClaudeAgentOptions(
    mcp_servers={"calc": calculator},
    allowed_tools=["mcp__calc__add", "mcp__calc__multiply"],
)
```

`create_sdk_mcp_server()` builds an in-process MCP (Model Context Protocol) server from the decorated functions. The server is named `calculator` but registered as `calc`, so the names are `mcp__calc__add` and `mcp__calc__multiply`.